**I keep holding Backspace to wipe half a line in the Claude Code prompt. Surely there's a faster way? I'm on a Mac, if it matters.**

Two shortcuts cover it. `Ctrl+K` deletes from the cursor to the end of the line, and `Ctrl+U` deletes from the cursor back to the start of the line. Claude Code stores the removed text in both cases, so you can paste it back with `Ctrl+Y`.

For a multiline prompt, press `Ctrl+U` repeatedly and it keeps clearing across lines. Since you're on macOS, `Cmd+Backspace` may already do the job: terminal emulators including iTerm2 and Terminal.app map that combination to `Ctrl+U`.